# Code review: request headers on a self-hosted Claude Managed Agents server

`inference.headers` is a map of header name to value that a self-hosted Claude Managed Agents server adds to every model call. The change under review tags calls for metering at the team's own model gateway. The author chose the header names.

```yaml
inference:
  headers:
    x-cost-center: 0042
    x-agent: { from: agent_id }
    x-call: { from: request_id }
    x-creator: { from: creator_subject }
    x-creator-issuer: { from: creator_issuer }
```

**Blocking: quote `0042`.** The server refuses to start on an unquoted value that YAML doesn't read as text, and `0042` and `true` are both such values. Write `x-cost-center: "0042"`, and quote every other fixed value too.

**Correct: the `{ from: <source> }` values.** This form fills in a value that identifies the call or its session. `request_id` is the ID of the model call. `agent_id` is the ID of the session's agent, even when a subagent makes the call. `session_id` and `environment_id` are also available for totals per session or per environment.

**Note: expected creator values.** `creator_subject` carries the single sign-on subject of whoever created the session, and `creator_issuer` carries the `issuer_url` of that creator's identity provider. A session created with the server API key reports `server` and `cma` respectively.

**Follow-up for the gateway.** Both creator headers exist for metering, so the gateway shouldn't grant access based on them. A subject can be an email address, so have the gateway remove both before it forwards a call. The server omits them from calls to an inference provider's own hostname.

**Placement.** `inference.headers` is file only, with no default and no environment variable, so the map stays in the settings file.